A freelance developer building follow-up emails for a yoga studio is unsure how to package the recipient, subject and text when calling Zoom's email service. Separate JSON fields seem natural, but the format is different.

According to the Zoom Mail reference in the partner-built Zoom plugin for Claude (Anthropic's knowledge-work-plugins repository), emails sent through the Zoom Mail REST API must be in RFC 2822 format, an email message format with header lines followed by a blank line and the body, and must be base64 encoded. The example builds one string, encodes it with `btoa()`, and posts it as the `raw` field with a Bearer access token:

```javascript
const message = `From: ${from}\nTo: ${to}\nSubject: ${subject}\n\n${body}`;
const encodedMessage = btoa(message);

await fetch(`https://api.zoom.us/v2/emails/mailboxes/${mailbox}/messages/send`, {
  method: 'POST',
  headers: {
    'Authorization': `Bearer ${accessToken}`,
    'Content-Type': 'application/json'
  },
  body: JSON.stringify({ raw: encodedMessage })
});
```